**A mobile sign-in screen needs the logo as a file**

A mobile app that builds "Continue with Claude" without HTML still follows the web button's colors and sizes, and so does a desktop app. Making the control larger or smaller scales each size with the font, apart from the border and the focus outline. For the artwork, Claude Platform OAuth (beta) provides a one-path SVG whose opening tag is:

```xml
<svg xmlns="http://www.w3.org/2000/svg" viewBox="0 0 24 24" width="24" height="24">
```

Its path is filled with `#D97757`, and the file is `claude-logo.svg`.